**Role updates and member removals when the identity provider is in charge**

Role updates and member removals are Admin API writes that a Claude Enterprise organization's single sign-on setup can block.

| Operation | Returns 400 when the identity provider... | Setups |
| --- | --- | --- |
| Role update | manages roles | advanced SSO, advanced SCIM provisioning |
| Member removal | manages membership | SCIM provisioning |

Read requests are outside these restrictions and work under any configuration.